The performance tips in the pdf skill's REFERENCE.md, part of Anthropic's anthropics/skills repository, begin with three pieces of advice for large PDFs. The first is to use streaming approaches instead of loading the entire PDF into memory. The second is to split large files with the qpdf command-line option `qpdf --split-pages`. The third is to process pages individually with pypdfium2, the Python binding for PDFium. The same reference gives this example of splitting into groups of pages.

```bash
qpdf --split-pages=3 input.pdf output_group_%02d.pdf
```